**Q: Tool list for the Prefect plugin for Claude?**

The Claude marketplace listing for the Prefect plugin names 15 tools, and its hosted tools are read-only. Ten start with `get_`: `get_automations`, `get_dashboard`, `get_deployments`, `get_flow_run_logs`, `get_flow_runs`, `get_flows`, `get_identity`, `get_object_schema`, `get_task_runs` and `get_work_pools`. Two start with `docs_`: `docs_get_release_notes` and `docs_search_prefect`. The remaining three are `list_authorized_workspaces`, `orientation` and `read_events`. Together they serve the plugin's stated purpose of connecting Claude to Prefect Cloud to inspect workflows, diagnose failed, late, or stuck runs, review workspace and worker health, and search current Prefect documentation and release notes.